An SDK worker, meaning a worker built with the official SDK, should use the latest SDK version when it serves a self-hosted Claude Managed Agents server. The worker in that version holds any tool call that needs approval until the approval arrives, and it never runs a call that a policy denies. Earlier SDK versions behave differently: a worker built on one of them executes each tool call the moment it comes in.